A graduate student keeps his thesis code in one folder and a borrowed dataset in another. He points his terminal session at the second folder and is suddenly asked whether he trusts it. When he tries the same folder with a background run, Claude Code turns it down.

This is how Claude Code 2.1.326 treats extra folders. In local terminal sessions, both the `--add-dir` flag and the `/add-dir` command show the trust prompt when the folder is one he has not trusted yet. Answering the prompt is the step that was added.

A background run behaves differently. `claude --bg` refuses a folder that has not been trusted. The practical order for him is to add the folder in a local terminal session, trust it there, and only then use it with `claude --bg`.